**Q: My manager wants numbers for our logging, asset mapping, and recovery efforts, and I'm new enough that I don't know what people measure. Any suggestions?**

Anthropic's Michael Moore proposes one metric for each in "Seven security projects for defenders to start now" (December 18, 2026). For observability, track how long it takes to answer your team's 10 incident questions, meaning the ones you would need answered in the first hour of an incident, such as "Which hosts talked to this address?" The estate map project is measured by the share of assets that have a verified owner and a recent update. Resilience is measured by how long it takes to rebuild a critical service from scratch.